A portfolio manager asks his developer colleague whether one typed question about three chip makers could be split among several AI workers and come back as a single answer. The Research Desk workshop app, in Anthropic's anthropics/cwc-workshops repository, is built that way on Claude Managed Agents.

The user chats with an agent called the head of research. It staffs the desk by dispatching one filing analyst per ticker through a custom tool that the app's own server fulfils. Each analyst delegates to sub-agent specialists, is graded by an outcome rubric, and writes what it learned into a shared memory store that persists across runs. A scheduled deployment turns the desk into a standing weekly memo. The README's sample question is: "Sweep NVDA, AMD and MU and rank them by margin durability. Where is inventory piling up?"